Anthropic Sandbox Runtime (srt) on Linux places a sandbox profile that is too long for the command line in an unnamed `O_TMPFILE` file, and this sets conditions on the wrapped command string. The string must run while the process that produced it is alive and before `cleanupAfterCommand()`, the call that releases the profile. The host must offer a directory that accepts an `O_TMPFILE` file (`os.tmpdir()`, else `/dev/shm`) and a readable `/proc/self/fd`. If these are missing, the over-long profile is refused at wrap time with the reason given, and no named file is used instead. Profiles short enough for the command line are not subject to any of this.